# Questions and answers: editing and clearing fields on a Claude Managed Agents agent

The answers apply to agent updates in Claude Managed Agents (beta), with code in the Python SDK. Some behavior is different on Amazon Bedrock.

**Does an update need the whole configuration?**
No. Fields that are left out keep their stored values. This call changes the system prompt alone:

```python
updated_agent = client.beta.agents.update(
    agent.id,
    version=agent.version,
    system="You are a helpful coding agent. Always write tests.",
)

print(f"New version: {updated_agent.version}")
```

**What does `version=agent.version` do there?**
It makes the change conditional on the agent still being at the version that was last read. Removing that argument turns the call into an unconditional update. The resulting version number is available as `updated_agent.version`.

**When does the version number move?**
A new version is created when the update changes the configuration.

**Is a new system prompt appended to the old one?**
It is not. `system`, `description`, `name` and `model` each take the new value in place of the previous one.

**Which of those four can be emptied?**
Only `system` and `description`, by sending `null`, which is `None` in Python:

```python
cleared = client.beta.agents.update(
    agent.id,
    version=updated_agent.version,
    system=None,
)
```

An agent must always have a `model` and a `name`, so clearing either is not possible.

**How are all tools, MCP servers or skills removed?**
Send an empty array or null for `tools`, `mcp_servers` or `skills`. A non-empty array is a full replacement as well, so adding one entry means sending the existing entries along with it.

**Can an archived agent still be edited?**
No, the API rejects the update.